A developer at a large company finds that the MCP server she runs on her own laptop keeps being stopped by Claude Code. Her company's Claude organization is managed in Anthropic's Enterprise Admin Console.

The cause may be an admin setting that Claude Code enforces as of version 2.1.335. In an organization managed in the Enterprise Admin Console, Claude Code stops local MCP servers when the setting "Allow local MCP servers" is off. MCP servers supply tools to Claude, and a local one runs on the user's own machine.

One exception exists: a local server keeps running if an admin's allowlist names it. Her route, then, is through an administrator, who can either add her server to the allowlist or turn "Allow local MCP servers" on.